**Our leaderboard of top Claude callers mixes people, bots and keys. How can I tell them apart so each kind gets its own section?**

Group by `actor` in the Usage and Cost Analytics API (beta) and read the `type` field. With `group_by[]=actor`, each row's `actor` is an object, and `type` says which kind of identity it is: a user, a service account, a federated cloud identity, or an API key. Handle `actor: null` separately, because that row holds usage that can't be attributed to any identity and has no object to inspect.

This Python SDK example prints each actor with its request count:

```python
import anthropic

client = anthropic.Anthropic()

rows = client.beta.organization.analytics.usage.list(
    starting_at="2026-09-01T00:00:00Z",
    ending_at="2026-10-01T00:00:00Z",
    group_by=["actor"],
    order_by="requests",
)

for row in rows:
    print(f"{row.group.actor}: {row.usage.requests}")
```